**Storyboard: a two-turn slide editor for the terminal, in Go**

The tool takes a topic, asks Claude for a presentation through Anthropic's `pptx` Agent Skill, then accepts an edit. It uses the Anthropic Go SDK and `claude-opus-5-6`.

**Frame 1: the user names a topic.** The program builds its parameters once and sends them.

```go
skills := []anthropic.SkillParams{
    {Type: anthropic.SkillParamsTypeAnthropic, SkillID: "pptx", Version: anthropic.String("latest")},
}
params := anthropic.MessageNewParams{
    Model:     "claude-opus-5-6",
    MaxTokens: 16000,
    Container: anthropic.MessageCreateParamsContainerUnion{
        OfContainers: &anthropic.ContainerParams{Skills: skills},
    },
    Tools: []anthropic.ToolUnionParam{
        {OfCodeExecutionTool20260521: &anthropic.CodeExecutionTool20260521Param{}},
    },
    Messages: []anthropic.MessageParam{
        anthropic.NewUserMessage(anthropic.NewTextBlock("Create a 3-slide presentation on X")),
    },
}
response, err := client.Messages.New(ctx, params)
if err != nil {
    log.Fatal(err)
}
```

**Frame 2: the deck is fetched.** The program gathers every `output.FileID` found in the code execution result blocks' `b.Content.Content`, then passes each id to `client.Files.Download(ctx, id, anthropic.FileDownloadParams{})`.

**Frame 3: the user asks for more.** Reusing `params` keeps the code execution tool and the `Skills` list identical to the first turn, which is what a follow-up calls for. Two things are added: history and the container id.

```go
params.Messages = append(params.Messages,
    response.ToParam(),
    anthropic.NewUserMessage(anthropic.NewTextBlock("Add a fourth slide")),
)
if response.Container.ID != "" {
    params.Container.OfContainers.ID = anthropic.String(response.Container.ID)
}
```

The conversation now runs original request, Claude's reply, new request. The id sits beside the skills instead of replacing them, and it is set only when non-empty, because a response without a container reports `""`.

**Frame 4: send and fetch again.** The program calls `client.Messages.New` with the updated `params` and repeats Frame 2 on the new response.